User OAuth with Whiteboard scopes is described as "the verified working path" for two Zoom Whiteboard MCP tools, `list_whiteboards` and `get_a_whiteboard`. That assessment comes from the `zoom-mcp/whiteboard` skill in the partner-built Zoom plugin for Claude (repository anthropics/knowledge-work-plugins). The claim names only those two tools, and it depends on the user OAuth token carrying Whiteboard scopes.